StubHub has a listing on the Claude marketplace, at claude.com/marketplace/plugins/stubhub, under the tagline "Find tickets on the World's Largest Ticket Marketplace". The listing describes StubHub as a way to explore live events directly from Claude. It carries a button labeled "Add to Claude", which is how a user adds StubHub to Claude.